On Claude Platform on AWS, the way to refer to AWS External Storage when creating a Workspace is its bucket ARN, in the form `arn:<partition>:s3:::<bucket_name>`. That same ARN is what responses give as the storage's `id`. Passing the `estrg_` ID of AWS storage doesn't work, and neither does a value that fits neither the ARN nor the `estrg_` form. In both cases the beta Create Workspace call answers with status 400 and the code `invalid_storage_arn`.